The owner of a family job shop runs everything out of one building and wonders why his setup should mention locations at all. He may open a second shop later and does not want to redo anything. The Claude for Manufacturing plugin treats one plant as a site regardless. In its config profile, the setup file each skill reads by heading match, a single-site plant gets one site block named `(default)`. The profile's example marks a default site like this:

```markdown
### Site: Fairview (default)
```

Two reasons are given. With a site block always present, the read path is identical for every skill, whether the company has one plant or several. And when a second site is added later, nothing changes about how the first one is read.